"It looked right on the three I tried" is all the evidence a developer has for a prompt that summarizes aircraft-leasing contracts with Claude through the Claude API. A teammate proposes a rewrite, and neither can say which version is better.

A summarization prompt often needs testing and optimization before it is production ready. Readiness is determined by evaluating summary quality with a systematic process that combines quantitative and qualitative methods. The starting point is the project's defined success criteria. A strong empirical evaluation built on them is what makes it possible to optimize the prompt, because both versions can be measured the same way.

Metrics that can go into the evaluation include ROUGE scores, BLEU scores and contextual embedding similarity, which compare output with reference summaries, along with LLM-based grading against a rubric and human evaluation by legal experts.